**The NAMING DECISION comment**

The marketplace guide in the plugin-dev plugin's command-development skill (anthropics/claude-plugins-official) recommends recording why a Claude Code slash command has its name. The rationale goes in an HTML comment that lists the rejected alternatives and the qualities the final name balances. The guide illustrates this with `/deploy-app`:

```markdown
<!--
NAMING DECISION:

Command name: /deploy-app

Alternatives considered:
- /deploy: Too generic, likely conflicts
- /app-deploy: Less intuitive ordering
- /my-plugin-deploy: Too verbose

Final choice balances:
- Discoverability (clear purpose)
- Brevity (easy to type)
- Uniqueness (unlikely conflicts)
-->
```